**After the `anthropic` 1.x bump, `test_forwards_top_k` has nothing left to check. What would you replace it with?**

Keep the test and change the parameter it checks. Its purpose was to prove that an option given to your code reaches the Claude API request, and that is still worth verifying. The Python SDK 1.x removed `temperature`, `top_p` and `top_k` from the Messages method signatures, where passing them now raises a `TypeError`, so those three no longer work as the subject.

Assert on parameters that still exist in 1.x: `stop_sequences`, `metadata`, `service_tier` or `max_tokens`. For example, have the test pass a specific `max_tokens` value or a `stop_sequences` list through your wrapper, confirm that it arrives in the `messages.create()` call, and rename the test to match.